**A provider review that failed this time**

Sometimes the provider behind a Claude Desktop LLM gateway can't perform its review of Auto mode actions on a given attempt. Retesting later is the first response, and a line that persists across tests is a reason to send the diagnostic report to your Anthropic representative. You can recognize the case by a `no_verdict` line whose reason starts with `server_unavailable_`, leaving aside `server_unavailable_disabled`, the separate reason for a review that the provider switched off.